Pasting a diagnostic command returns nothing for a developer at a bike-share operator. His team applies manifests with Kustomize and named the install `fleet-link`, while the command he copied says `mcp-tunnel`.

The commands for checking a Claude Enterprise MCP tunnel follow default rules unless a step says otherwise:

- **Helm:** commands use `values.yaml` and the name `mcp-tunnel`.
- **Docker Compose:** commands run in the install's deployment directory.
- **Another install name:** that name replaces `mcp-tunnel` in each step and command, including on linked pages.
- **Argo CD or `kubectl apply`, including Kustomize:** the Helm instructions apply wherever the tool has none of its own.

He therefore follows the Helm instructions and swaps in his name:

```bash
kubectl -n fleet-link get pods -l app.kubernetes.io/component=gateway
```

If his tunnel is a research preview one, the checks apply only from release 3.0.0.